Step 4 of the `cold-call-prep` skill, in the Law Student plugin of Anthropic's claude-for-legal repository, is a post-drill summary written from a markdown template. Its heading carries the case and the date. Below that come the number of questions drilled and three groups: Strong for confident and right answers, Shaky for guesses or hedges, and Missed for questions the student didn't know.

```markdown
# Cold-Call Prep — [case] — [date]

**Questions drilled:** [N]
**Strong:** [questions where they were confident + right]
**Shaky:** [questions where they guessed or hedged]
**Missed:** [questions where they didn't know]
```